One recruiter at a staffing agency has started hiring abroad and needs different dialing destinations from her colleagues. The helpdesk developer, Tomás, wants his ticket automation to adjust the settings for that single person and asks which permissions apply.

User-level Zoom Phone outbound calling uses the resource name `user_outbound_calling_rule`, as listed in the Zoom plugin's granular OAuth scopes reference in anthropics/knowledge-work-plugins. The four scopes are `phone:read:user_outbound_calling_rule`, `phone:write:user_outbound_calling_rule`, `phone:update:user_outbound_calling_rule` and `phone:delete:user_outbound_calling_rule`, and each carries an `:admin` or `:master` suffix.

Tomás would use the read scope to get the recruiter's countries and regions or list her exception rules, and the update scope to change the countries or regions or edit a rule. Adding an exception rule takes `phone:write:user_outbound_calling_rule:admin` or `:master`, and removing it later takes `phone:delete:user_outbound_calling_rule:admin` or `:master`.